**Why one colleague sees another's Claude Desktop chats**

Two members of an Enterprise Admin Console organization can each use their own Claude account and still see one another's conversations. This happens when they use the same operating login on one computer, and signing out with **Log out** leaves the chats in place. A separate computer login for every user prevents it, because Claude Desktop stores conversation history by computer login and organization instead of by Claude account.